**When the typed address and the provider's address differ**

Someone may type one email address into Claude for Government and have the identity provider send back another. This mismatch is not a dead end, because the person is allowed to go on under the address that the provider returned. The page reporting it is titled **Signed in with a different account**. Should no organization be found after they continue, the tenant administrator has two fixes: verify the domain that the provider's address uses, or change the provider so that it sends the correct address.